A plugin reload requested through Remote Control or relayed from Slack has no effect in a Claude Code session that lacks an interactive terminal. The only result is the reply `/reload-plugins isn't available over a remote connection in this session.` To get the plugins reloaded in such a session, on Claude Code v2.1.260 or later, put `/reload-plugins` directly in the desktop app's prompt box or in the prompt passed with `-p`.